`option.WithJSONSet()` in the Anthropic Go SDK for the Claude API accepts an sjson path, meaning the syntax of github.com/tidwall/sjson, followed by a value. Because a path can reach into nested objects, the option can set fields below the top level of the request body. In this example, whose `Foo` types are made up, the path `data.last_name` places `last_name` inside the `data` object built from the typed struct.

```go
params := FooNewParams{
	ID: "id_xxxx",
	Data: FooNewParamsData{
		FirstName: anthropic.String("John"),
	},
}
client.Foo.New(context.Background(), params, option.WithJSONSet("data.last_name", "Doe"))
```